**What do real data citations look like in the S&P Global earnings preview appendix? Which functions show up?**

The `earnings-preview-single` skill's appendix examples cite three S&P Capital IQ MCP functions, the tool calls that fetch the raw data. `get_financial_line_item_from_identifiers` appears for revenue and diluted EPS, `get_prices_from_identifiers` for daily prices, and `get_capitalization_from_identifiers` for market cap. All four examples use Walmart's ticker, WMT:

```
S&P Capital IQ — get_financial_line_item_from_identifiers(identifier='WMT', line_item='revenue', period_type='quarterly', period='Q3 FY2026')
S&P Capital IQ — get_financial_line_item_from_identifiers(identifier='WMT', line_item='diluted_eps', period_type='quarterly', period='Q3 FY2026')
S&P Capital IQ — get_prices_from_identifiers(identifier='WMT', periodicity='day')
S&P Capital IQ — get_capitalization_from_identifiers(identifier='WMT', capitalization='market_cap')
```